Tool search, context editing, compaction and code execution were among the levers that failed to earn a place in the worked example of Anthropic's cost-optimization cookbook. The tool schemas were too small for tool search, the loops were too short for context editing or compaction, and there was no numeric work for code execution. The levers that came closest on cost each gave back a correct answer. Profiling a workload's Claude API costs beforehand keeps the optimization from being blind.